Two organizations retiring Amazon S3 buckets in the Enterprise Frontier Safeguards (EFS) beta can get different answers. The first is on Claude Platform on AWS, and a workspace has used its bucket, so it can't delete the destination. The second is on Claude Platform and can go ahead only if Anthropic's records list its use of Claude as internal tools and nothing else. What they are both trying to delete is the bucket's storage destination, and an organization that can't should consult its Anthropic account team before removing Anthropic's access.